`[Pasted text #N]` is the collapsed placeholder that stands in for pasted text in the dispatch input of Claude Code's agent view, the field where you describe a new task. In v2.1.207, pasting the same text again began expanding that placeholder instead of adding a second one. The same release made a background session that was named by accepting a plan show that name on its row. Agent view is in research preview.